A company that places an AI system inside a product carrying its own name or trademark is treated as provider for that product, according to Anthropic's ai-governance-legal plugin. The plugin's cold-start-interview skill, which walks users through EU AI Act roles when they are not sure which one they hold, calls this role the product manufacturer.